**We mix our own Python tools with tools from an MCP server. How do I tell them apart in Claude traces?**

The span name's prefix tells you. Claude's OpenTelemetry tool spans are named with the tool kind, a space, then the tool name. `anthropic.custom_tool_use <name>` marks a tool you defined and an SDK tool runner ran. It exists only as an SDK span, emitted inside your process.

`anthropic.mcp_tool_use <name>` marks a tool from an MCP (Model Context Protocol) server, whether the SDK's MCP helpers or the Claude API's MCP connector ran it. A third kind, `anthropic.tool_use <name>`, covers server tools such as `web_search` and Managed Agents prebuilt tools that the API runs. SDK and API spans are both in beta, so these names can change.